A developer at an asset manager is reading through plugin files to learn which component does the analytical work when someone asks for a quarterly results report. In the equity-research plugin of Anthropic's GitHub repository anthropics/financial-services, the earnings command file (`plugins/vertical-plugins/equity-research/commands/earnings.md`) hands that work to a skill in its third step. The instruction reads:

```
Use `skill: "earnings-analysis"` to create the report
```

Under it the command lists five parts of the job: data collection, beat/miss analysis (how results compared with consensus estimates and expectations), key metrics analysis, chart generation and report creation. The developer now has the skill's exact name, earnings-analysis, and knows that it is loaded after the command has gathered the company and quarter and verified that the data is current.